In-house marketing teams and pay-per-click (PPC) agencies are the two audiences named for a paid search agent on the Claude marketplace that can manage multiple brands and client accounts. The campaigns it runs are on Google Ads and Microsoft Advertising (Bing Ads), and the agent is the plugin Adspirer Search Ads.